When a Claude Managed Agent runs can be settled in three ways in the launch-your-agent skill: on demand in a session, on a trigger from the founder's app, or on a clock. If the founder says the work is recurring, the skill writes `deployment.json`, sends the call below, and then performs a manual `/run` as a test.

```
POST /v1/deployments
```

What this creates is a scheduled deployment, driven by cron.